**Turns, background work, sandboxes, and history in Claude Managed Agents**

Several things exist at once inside a Claude Managed Agents (beta) session, and each comes to an end for a different reason.

The shortest-lived is the *turn*, the stretch of work that a `user.message` starts. You can cut a turn short with the event `{"type": "user.interrupt"}`. To redirect the agent as well, place a `user.message` after the interrupt in the `events` array of the same `client.beta.sessions.events.send` call (the Python SDK's method).

An interrupt's reach differs by kind of work. Open *workflow runs* survive it, since it ends none of them. *Scripts* do not fare the same way. In a session with async tools, the agent writes scripts and calls its tools from them, and an interrupt ends the unfinished scripts on the threads that it reaches, closing their calls.

The *session* outlasts its turns. It persists between interactions, so an application saves the session ID and, when more work comes up, sends another `user.message` to that ID.

The *sandbox* has a fixed lifespan. Claude Managed Agents takes a checkpoint when the session goes idle, preserving the filesystem, installed packages, and agent-created files. That state is kept for only 30 days after the sandbox is created, however often the session is used. Past that point it cannot be recovered, and resuming the session yields a fresh sandbox.

The *conversation history* has no such clock and stays until you delete the session.

| Thing | What ends it |
| --- | --- |
| Turn | Completion, or `user.interrupt` |
| Unfinished async-tool script | An interrupt that reaches its thread |
| Open workflow run | Not an interrupt |
| Sandbox state | 30 days from sandbox creation |
| Conversation history | Deleting the session |